# Design note: three kinds of extra thread under async tools

A Claude Managed Agents session (beta, header `managed-agents-2026-04-01`) can have threads beyond the primary one. With async tools, where the agent's scripts can have tool calls open, each kind of thread follows its own rules.

## Subagent threads

A subagent's final reply to the primary thread is held until the subagent's turn ends. The subagent can still send a message earlier. Sometimes a subagent reads a script's output and then waits without replying to the primary thread. The server can remind it once to reply, and that reminder adds a model request.

## Workflow run threads

A run's thread inherits the subagent rules and has two of its own.

First, a stop other than the budget fails the thread. Its scripts end and its open calls close, including calls that wait on you for an answer.

Second, success also cleans up. When the server accepts the thread's result, it ends the thread's scripts and closes their calls. A client that is still working on one of those calls can get a 400 when it sends the result, once the server has archived the thread.

## Advisor threads

Async tools don't apply to an advisor model's thread, and the same holds for the thread of an outcome evaluation. The thread that asks for advice stays `running` during the consultation, and a message can wait for the advice.

## Consequences for the client

- Treat an early message from a subagent as distinct from its final reply.
- Allow for an added model request when a subagent is reminded to reply.
- Expect that calls on a run's thread can close after either a failure or an accepted result.
- Allow for a delay on messages sent during an advisor consultation.